**Q: I assume Travis Bryant scored all 4,000 of his Anthropic accounts against a single rubric in Claude Cowork. Correct?**

He used two. For his account propensity scoring, which gives each account a score so that account executives can prioritize their territories, Bryant defined two five-dimension scoring rubrics with Claude: one for tech accounts and one for industries, his label for everything outside mid-market tech. The tech rubric's five dimensions were:

1. agent opportunity
2. internal transformation
3. AI commitment
4. white space against existing spend
5. industry fit

Bryant, Anthropic's Head of US Mid-Market GTM (go-to-market), set the rubrics before pointing Claude Cowork at the account list.